**Q: What does the two-minute ip-legal setup actually capture?**

As described in the preamble of the cold-start interview for the claude-for-legal ip-legal plugin, the 2-minute quick setup records your role, your practice setting, your jurisdiction and the IP areas you actually work in. Those areas are trademark, patent, copyright, trade secret and OSS (open source software). For three other items it supplies working defaults instead of your own positions: enforcement posture, approval thresholds and brand watch. Your real enforcement posture, with its actual triggers, belongs to the 15-minute full setup, as do your approval matrix and brand watch list.